An HR software vendor deploys its onboarding agent on Kubernetes. One text setting holds an identifier made only of digits, beginning with a zero. After deployment the value in use doesn't match what the developer typed, yet no error appeared anywhere.

This is a known trap in the settings file of a self-hosted Claude Managed Agents server. Text that looks like a number or a boolean must be quoted, as in `"0123"`. Without the quotes, one of two things might happen: the server might not start, or Helm might change the value with no error.

The silent change is what he ran into. He opens his values file, finds the entry in `server.config` (the Helm chart value that holds the server's settings file) and wraps the identifier in quotes. Any other text that resembles a number or boolean gets the same treatment.